Priya is designing an agent for a subscription business. It should pull the billing history only of accounts that an earlier check flags as overdue, and she is unsure how to avoid a separate model turn for every decision.

When one tool call depends on the results of previous calls, Programmatic Tool Calling (PTC) in the Claude API is a good choice. PTC lets Claude write code that calls tools inside the code execution environment, so the code can inspect the first results and make the follow-up call only where the condition holds. The Claude Cookbook's expense example of November 24, 2025 had the same shape: custom budgets were checked only for employees who had exceeded the standard limit. Priya's overdue check plays the role of that limit test, and the billing lookup is the dependent call.